Substantial accuracy gains over single-agent approaches are what Anthropic reported for multi-agent search in its January 23, 2026 article "Building multi-agent systems: When and how to use them," attributing them to exploration across larger information spaces. The design cited there starts with a lead agent analyzing the query. Several subagents are then spawned to pursue different facets in parallel, searching on their own before sending back distilled findings. Anthropic's research team documented this design as its multi-agent research system.